A cloud sandbox in Claude Managed Agents (beta) is an isolated Linux container that runs on infrastructure managed by Anthropic. It arrives with programming languages, databases, and utilities already installed, so the agent can use them right away with no installation step. That pre-installed toolset belongs to environments of the `cloud` type. A self-hosted sandbox is different: it runs on your own infrastructure and contains whatever your worker provides.